**I'm going through what the Steadybit connector exposes to Claude. What's there for looking at runs and their metrics?**

Steadybit's connector refers to runs of a chaos experiment as executions, and nine tools cover executions and metrics. Six concern the execution itself: `analyze_execution`, `cancel_execution`, `get_execution`, `get_execution_artifact`, `get_execution_log` and `get_execution_report`. Three concern metrics: `get_execution_metric`, `list_execution_metrics` and `list_metric_label_values`. The capabilities described for the connector in this area are reviewing past executions step by step, reading execution logs, querying the metrics recorded during a run, cancelling runs, and analyzing why an experiment failed.